# Troubleshooting: inputs and return values in tool runner functions (C#, Go, Java)

These entries cover the beta tool runner in the Claude SDKs, the helper that executes your function whenever Claude calls a tool.

**C#: the `Run` delegate's arguments or result have the wrong shape.** On a `BetaRunnableTool`, `Run` looks like `(toolUse, _) => ...`. Look up each argument by name in `toolUse.Input`, using `GetString()` for text or `GetDouble()` for a number, and return text through `Task.FromResult<BetaToolResultBlockParamContent>`:

```csharp
Run = (toolUse, _) =>
{
    var a = toolUse.Input["a"].GetDouble();
    var b = toolUse.Input["b"].GetDouble();
    return Task.FromResult<BetaToolResultBlockParamContent>($"{a + b}");
},
```

**Go: the handler returns a plain string or omits the error.** A handler takes `context.Context` and your input struct, and has two results: an `anthropic.BetaToolResultBlockParamContentUnion` and an `error`. Place text under `OfText`. Here `GetWeatherInput` is the tool's input struct:

```go
func(ctx context.Context, input GetWeatherInput) (anthropic.BetaToolResultBlockParamContentUnion, error) {
	return anthropic.BetaToolResultBlockParamContentUnion{
		OfText: &anthropic.BetaTextBlockParam{Text: "20°C, Sunny"},
	}, nil
}
```

**Java: the function hands back a bare `String`.** The expected type is `BetaToolResultBlockParam.Content`, so wrap the text with `BetaToolResultBlockParam.Content.ofString()`. No manual parsing is needed on the way in, because the argument already is an instance of the tool's input class.

**Java: the tool needs a service that lives elsewhere in the application.** The function of a `BetaRunnableTool` is a lambda, which lets it use an existing object directly. Below, `weatherService` is an instance of your own `WeatherService` class, and `GetWeather` is an input class with public `location` and `unit` fields:

```java
BetaRunnableTool getWeather = BetaRunnableTool.of(
    GetWeather.class,
    input -> BetaToolResultBlockParam.Content.ofString(
        weatherService.currentWeather(input.location, input.unit)));
```

**Any of the three: the result is a number or a JSON object.** Encode structured data as a string before returning it.